An application that depends on a backup model being attempted after a refusal should know where that can silently not happen. With Claude Opus 5.6 and Claude Sonnet 5.6, a conversation stored server-side by the Claude Messages API might return `stop_reason: "refusal"` without the `fallbacks` models having been tried, and no error signals it. The fix is to send the complete conversation as a plain request, or to switch off the stored conversation in a tool runner that uses one. The feature being dropped is message threads: the beta `thread` field, header `message-threads-2026-08-12`.